Kenji, a platform engineer at a game studio, wants each department to get its own tools and skills when using Claude in Word, and some people also need their own access token. He asks what the cheapest way is to deliver settings that differ by person.

Per-user config for the Claude Office add-in uses one of two mechanisms, chosen by what is being carried. Extension attributes are written with an `az rest PATCH` per user. They are less work, but they are always flat strings of at most 256 characters, and on Anthropic's Entra app they hold only eight connection keys, such as a token, region or role.

A bootstrap endpoint is an HTTPS service the organization builds. It takes more work but has no shape limits, and it carries `mcp_servers`, `skills`, any other provider, telemetry or policy key, and anything structured. Kenji's tokens fit attributes; his tools and skills need bootstrap.